Hikers read trail briefings on small phone screens, so the outdoor app's product manager wants the Claude-written text tight, provided no water source or steep section gets dropped. The developer starts coding a rule that fails any briefing over a set length.

A preference like "shorter is better, but not at the cost of completeness" is a tradeoff. The `/claude-api build-eval` workflow prefers a continuous measure that the eval can report over a hard pass/fail cutoff. A binary grade throws away the shape of the tradeoff: a briefing slightly over the line looks the same as one three times too long. Reported as a number for each case, length can be read next to completeness. If the manager later wants a firm limit, a threshold can still be applied to the continuous score.